**Q: I'm auditing a 2025 Claude agent config that lists `bash_20250124`, `text_editor_20250124` and `computer_20250124`. Which of those is the reason it sends `computer-use-2025-01-24`?**

Only `computer_20250124`. When Anthropic released these three tool versions on February 24, 2025, the computer use tool required the `computer-use-2025-01-24` beta header, while the bash tool and the text editor tool needed no beta header at all.

The point of that release was separation: it decoupled the text editor and bash tools from the computer use system prompt. `bash_20250124` and `text_editor_20250124` kept the same functionality as their previous versions but became independent of computer use. As released, then, a config using just those two tools had no need for the header.